Cloud credits are pulling a subtitle-localization service away from `api.anthropic.com`, toward either AWS or Google Cloud. Before choosing, its developer wants to know whether data handling will differ and whether the no-storage arrangement the team has today can be had there too.

Claude Platform on AWS and Claude Models on Google Cloud (Anthropic managed) both follow the same data retention policy as the first-party Claude API. Zero data retention (ZDR), under which Anthropic does not store prompts or responses at rest after the response is returned, apart from legal or misuse needs, is available on request on each. The developer asks the Anthropic account representative, and the account team enables it per organization, so a new organization does not inherit it. On Amazon Bedrock and Claude Models on Google Cloud (Google managed), the cloud provider is the data processor instead.